For global drug regulatory data and intelligence, the Claude marketplace lists a plugin from Clarivate. That plugin takes the form of an MCP (Model Context Protocol) server, and it is marked as Anthropic verified. Clarivate's server is named Cortellis Regulatory Intelligence, and it appears in the marketplace under the shorter title Cortellis.